**Where's the mobile access control in Claude Team? Any caveats?**

Go to Organization settings > Capabilities > Claude mobile apps. That is the location on both Team and Enterprise plans, and it stayed the same when, on Dec 9, 2026, the setting was extended beyond the Claude mobile apps to cover claude.ai in phone and tablet browsers, push notifications to the mobile apps, and Claude Duet voice calls. The setting governs access to your organization from mobile. As for caveats, it does have limitations, and Claude's Help Center is where the current ones are listed.